A contractor, Dmitri, switched Claude Code to refuse every unlisted host for sandboxed commands. Then he cloned a client repository whose settings pre-approve a package mirror, and connections to that mirror were refused anyway.

This follows from what counts as the allowlist under `sandbox.network.strictAllowlist`, the setting that denies off-list hosts instead of prompting. The allowlist consists of `sandbox.network.allowedDomains` plus domains from allow rules that apply to the sandbox. With `strictAllowlist` on, however, Claude Code ignores a repository's allowlist entries, and it also ignores auto mode's per-command allowed domains.

Dmitri can add the mirror to `allowedDomains` in his user file, `~/.claude/settings.json`. That won't help if his organization has set `allowManagedDomainsOnly`, because the allowlist is then only the entries in managed settings.